The escalation table in the reconciliation skill of Anthropic's finance plugin includes example triggers based on time as well as amount. A reconciling item, meaning an open difference from an account reconciliation, gets supervisor follow-up once it is older than 60 days and controller or management review once it is older than 90 days. A growing trend over 3 or more consecutive periods triggers a process improvement investigation. All of these thresholds are illustrative, and each organization should adjust them to its materiality level and risk appetite.